`sparkSummary` is the field that holds a contact's Spark summary in Common Room, Spark being one of the research sources that the Common Room plugin draws on. In step 3 of the plugin's compose-outreach skill, Claude is told to read this field, if Spark is available, for the contact's persona, background and influence signals. What it finds there is used to set the tone and angle of the outreach.